**The external-reference warning in design-space-explore**

The design-space-explore skill in Anthropic's Claude for Manufacturing plugin tells Claude to warn the engineer before generating variants whenever the CAD model has external references, meaning references to geometry in another document. The skill describes this as "a warning, not just a logged flag". Claude names what is referenced and says that variant generation can break it. The engineer can then decide whether to proceed with the risk understood, rather than discover a broken assembly reference after the batch runs.